While reviewing a colleague's note-taking bot, Leila wants a reference list of the settings to fill in before it enters a session: its name, its credentials, and whether sound and camera start on.

The session-join example in the Zoom plugin's guide for the Zoom Video SDK for Linux (anthropics/knowledge-work-plugins) sets these fields on a `ZoomVideoSDKSessionContext`, the object passed to `joinSession`:

```cpp
ZoomVideoSDKSessionContext ctx;
ctx.sessionName = "my-session";
ctx.userName = "Linux Bot";
ctx.token = "jwt-token";
ctx.audioOption.connect = true;
ctx.audioOption.mute = false;
ctx.videoOption.localVideoOn = false;

// For headless: add virtual speaker
ctx.virtualAudioSpeaker = new VirtualSpeaker();
```

The example sets `sessionName`, `userName` and `token`, which holds a JWT. It connects audio, leaves it unmuted, and keeps local video off. The last field, `virtualAudioSpeaker`, is added for a headless setup. Leila's colleague runs the bot in Docker with no physical audio devices, so she checks that this line is present.